An on-call site reliability engineer wants to be paged only when Claude Code has tried a request several times and still failed. His current rule matches every API error, and he is writing a script to stitch related errors together and guess which were final.

Claude Code's OpenTelemetry export already marks that moment. The event `claude_code.api_retries_exhausted` is logged once when an API request fails after more than one attempt. He can point the alert at that event name and discard the script. One detail matters for his counts: Claude Code emits it alongside the final `api_error` event, so the same failure appears under both names, and adding the two together would count it twice. Events travel over the logs exporter, for example:

```bash
export CLAUDE_CODE_ENABLE_TELEMETRY=1
export OTEL_LOGS_EXPORTER=otlp
```